Output quality is the approval gate for Agent Skills that asks whether a Skill produces correct, useful results. Consider a Skill, a packaged set of instructions for Claude, that generates reports: formatting errors or missing data in those reports count as a failure on this dimension. When evaluations show output quality staying consistently low, rewrite the Skill's instructions or add validation steps.